Looking for a place to type a site name, a retail chain's administrator chose `WebFetch` in the tool picker and found that Claude could no longer open any page. In Claude Desktop on third-party (3P), the picker doesn't take a site, and selecting `WebFetch` there removes Web Fetch for every site.

Blocking one site takes entries like these in `disabledBuiltinTools`:

```json
["WebFetch(domain:example.com)", "WebFetch(domain:*.example.com)"]
```

To add them in the in-app configuration window or the Enterprise Admin Console, she imports her full configuration as JSON with the entries included. In the Enterprise Admin Console, the import replaces the configuration, so she starts from the current configuration and adds the entries to it. They apply to Code sessions, and also to the Claude tab in Claude Desktop 20.24353.0 or later.